`BetaMessageBatchNewParamsRequestParams` holds the parameters of one request in a beta Message Batch, an asynchronous job sent through `client.Beta.Messages.Batches` in the Claude Go SDK. Its `Messages` field is filled with `BetaMessageParam` values. The non-beta struct, `MessageBatchNewParamsRequestParams`, uses `MessageParam` in the same field, so the two kinds of batch call for different message types.

```go
params := anthropic.BetaMessageBatchNewParamsRequestParams{
    MaxTokens: 16000,
    Messages:  messages, // []anthropic.BetaMessageParam
}
```